# The operator as the dividing line between two ways to use Claude on AWS

Claude Platform on AWS and Claude in Amazon Bedrock both let a developer call Claude through AWS. The first row of any comparison is the party that operates the inference stack: Anthropic for Claude Platform on AWS, and AWS for Bedrock. Other differences fall along the same line.

Feature timing is one. Claude Platform on AWS offers the full Anthropic platform experience, including Agent Skills, code execution, beta features, and the Messages API. Its features are typically available the same day as on the Claude API, with some feature limitations. Amazon Bedrock follows its own release schedule on both of its offerings, `bedrock-mantle` and `bedrock-runtime`. A developer who wants the Anthropic platform through an AWS account is the intended user of Claude Platform on AWS.

Data processing is another. Anthropic is the inference data processor on Claude Platform on AWS, and AWS holds that role on Bedrock, which runs entirely on AWS-controlled infrastructure. For this reason, regulated organizations that require FedRAMP High, or that need AWS to be the sole data processor, should choose Claude in Amazon Bedrock.

The split also shows in code, because each platform has its own Anthropic SDK client. Claude Platform on AWS uses `AnthropicAWS`, which is in beta. A Go program creates it with `anthropicaws.NewClient()`. The name is `AwsBackend` in Java, `AnthropicAws` in TypeScript, `AnthropicAwsClient` in C#, `aws::Client` in Rust, `Anthropic::AWSClient` in Ruby, and `Anthropic\Aws\Client` in PHP.